Listing a Claude Code plugin under a new name in a marketplace entry does not move its components to a new namespace, provided the plugin has its own manifest at `.claude-plugin/plugin.json`. Components, meaning the skills, commands, agents and other parts that the plugin supplies, remain namespaced under the manifest's `name` rather than the entry's. Where the entry's name does take effect is the `enabledPlugins` setting. Whether the entry sets `strict` to `true` or `false` changes neither outcome, because the precedence for `name` is fixed.